**Q: Hi! The sample wording in the template from Anthropic's clinical-trial-protocol skill is pretty good in places. Am I allowed to keep it word for word, or do I have to rewrite everything?**

You can keep it. FDA-Clinical-Protocol-Template.md, in the anthropics/healthcare repository, calls that wording example text, and it allows three treatments. Example text can be incorporated as written. It can be tailored to suit the study intervention (the template's term for the drug, biologic or device) and the design and conduct of the planned trial. If it is not appropriate to the protocol, it should be deleted.

In passages you keep, watch for `<angle brackets>`, which mark where specific information needs to be inserted.